**A user changed their mind halfway through a long Claude Managed Agents turn. What do I send, and does the work stop on the spot?**

Send `user.interrupt`, which travels like any other event. In TypeScript:

```ts
await client.beta.sessions.events.send(session.id, {
  events: [{ type: 'user.interrupt' }],
})
```

The stop is not immediate. The session keeps running until it reaches a safe boundary, and only then goes idle. Keep reading the event stream until the session is truly done, meaning that you see `session.status_terminated`, or `session.status_idle` with a `stop_reason.type` other than `requires_action`. One exception applies: an interrupt sent while the session is paused at its budget is accepted and ignored, and it never appears on the stream.